**Q: My understanding is that the deal-screening skill in Anthropic's private-equity plugin runs as a fixed sequence: pull the facts, test them, assess, then write up. Have I got that right?**

Yes. The skill, found in the anthropics/financial-services repository, lays out a workflow of four steps. Step 1, "Extract Deal Facts", pulls details from the CIM (confidential information memorandum), teaser or description provided. Step 2, "Screen Against Criteria", compares those details with the fund's investment criteria. Step 3, "Quick Assessment", gives a verdict with a bull case, a bear case and key questions. Step 4, "Output", is a one-page screening memo.